**Two privilege markings in oc-status**

The oc-status skill in Anthropic's litigation-legal plugin (anthropics/claude-for-legal) separates two markings. Each markdown draft opens with a work-product header, which applies only to the internal record. The outgoing email goes to outside counsel on a retained matter, and the skill describes it as itself a privileged communication. At the top of the sent email, the house privilege marking from the privilege conventions in the plugin's `CLAUDE.md` should replace that internal header. Typically it reads:

```
Privileged & Confidential — Attorney-Client Communication / Attorney Work Product
```